Saga — Project Tracker for AI Agents, a Jira-like tracker listed in the Claude marketplace, arranges work in a hierarchy of four levels. Its listing writes the order as Projects > Epics > Tasks > Subtasks. Projects are the top level, epics sit under projects, tasks sit under epics, and subtasks form the lowest level.